**Q: I'm hunting through the Claude Academy course about Claude on Vertex AI for the bit on caching prompts, and also sending pictures. Which section has those?**

Both are in "Features of Claude", the sixth section of the Claude Academy course "Claude with Google Cloud's Vertex AI". Pictures are handled in the "Image support" lesson. Caching takes up three lessons: "Prompt caching", "Rules of prompt caching" and "Prompt caching in action". The section also has a lesson on extended thinking, which comes first, and one on citations, which sits between image support and prompt caching. A quiz on features of Claude wraps it up. You'll find the section after "Retrieval Augmented Generation" and before "Model Context Protocol".